**I figured `stop_sequence` is what you get when Claude is simply done talking. Is it the same as `end_turn`?**

They're different. On a Claude API response, the `stop_reason` field records why generation stopped, and these values point to separate causes. `end_turn` is the natural finish: Claude completed its response. `stop_sequence` means generation hit a custom stop sequence.

A third value is worth telling apart from both. `max_tokens` means the response ran into your `max_tokens` limit, and the fix is to increase that limit or use streaming. In the Python SDK:

```python
if response.stop_reason == "end_turn":
    print("Finished naturally")
elif response.stop_reason == "stop_sequence":
    print("Hit a custom stop sequence")
elif response.stop_reason == "max_tokens":
    print("Limit reached: increase max_tokens or use streaming")
```